A genealogy research app's developer wrote `if not data: break` in the loop that collects Anthropic's flagged cases and messages over HTTP. The loop sometimes ends early, with results still waiting.

An empty `data` array is not the end signal in the Safety Cases API, which is in beta and part of the Compliance API. A page can be short, or hold nothing, while `next_page` is still set. Only this value means the list is complete:

```json
{ "next_page": null }
```

The corrected loop reads `next_page` from each response, sends it as the `page` parameter of the next request, and stops once it is `null`. One rule covers both lists: Safety Cases at `/v1/compliance/review/cases` and Safety Notices (messages from Anthropic) at `/v1/compliance/review/notices`. A `next_page` value works only inside one list result, so it isn't saved between runs.